To learn what a plugin's installation preference was before an org admin changed it, read the `plugin_installation_preference_updated` activity from `GET /v1/compliance/activities` in Anthropic's Compliance API. A group-level override reports the group's earlier value, and an org-level change reports the organization's earlier value. If none was set previously, the field is left out of the activity. That field is named `previous_installation_preference`.